A business may want sophisticated misuse of Claude to be detected and also want no outside party to keep its data. The second condition is called zero data retention (ZDR): Anthropic does not retain the enterprise's data, and cloud providers do not retain it either. Anthropic built one product for business customers to meet both conditions, and it says the misuse detection in that product is state-of-the-art. Its name is Enterprise Frontier Safeguards, shortened to EFS.